**Q: I'm porting a pile of `ant` scripts from the Claude API to Claude Models on Google Cloud (Anthropic managed). Which familiar options should I grep for because they won't behave?**

Search for three groups:

- **`ANTHROPIC_WORKSPACE_ID` and `--workspace-id`.** Both send a header that this platform refuses, so unset the variable and drop the flag. Use `ANTHROPIC_GOOGLE_CLOUD_WORKSPACE_ID` or `--google-cloud-workspace-id` instead.
- **`--base-url` and `ANTHROPIC_BASE_URL`.** The `ant` CLI doesn't use them here. The URL override is `--google-cloud-base-url` or `ANTHROPIC_GOOGLE_CLOUD_BASE_URL`, and that URL receives your Google token.
- **`ant beta:worker`.** The command isn't supported on this platform.

Also grep for `--profile`, `--api-key-stdin` and `--auth-token-stdin`, which outrank the Google Cloud settings. Run the ported scripts on `ant` 1.43.0 or later.